**Fewer PR Steward comments without stopping its work**

If Claude Code's PR Steward agent leaves more progress updates on your GitHub pull requests than you want, you can quiet it and let the work continue. Most progress-only comments go away, including the opening comment and the post-merge comment. Replies in review threads, answers to questions, and comments about things that need your attention keep arriving. This mode is called muting PR Steward.